# Field guide for Google Cloud projects in the Verification Portal

Google Cloud projects link to Claude Platform through Anthropic's Verification Portal, where you run the setup that the portal shows and Anthropic then verifies access. Four details account for the problems covered here.

## The command is refused

Either of these phrases in the command's error points to the same cause:

- “do not belong to a permitted customer”
- “not in permitted organization”

A domain-restricted sharing policy is in force. That kind of policy lets IAM grants go only to members of your own organization. The command names Anthropic's verifier service account, and your Google Cloud organization admins have to let this project grant it a role. Once they have, run the command again.

## The policy changed, but nothing else did

Allow as long as 15 minutes for a policy change to apply. Some policies can allow only whole organizations. In that case the admins need an ID to allow, and your Anthropic account team supplies it.

## The command ran, but the portal can't verify

“Couldn’t verify access” during linking may only mean that the cloud hasn't applied the setup yet, which can take a minute. Give it that minute and click **Try again**. A repeated failure sends you to the likely causes printed under the message, and **Back to instructions** reopens the setup.

## The project must be entered a second time

When a refresh of an already linked project reports “Couldn’t verify access”, you grant access again through **Link account** on the **Linked accounts** page. The value to type is the project ID. The page lists a number for the project, and that number is the wrong thing to enter.